**Dynamic workflow sizes in Claude Code 2.1.271**

Dynamic workflow size in Claude Code was adjusted in two ways by version 2.1.271, released September 14, 2026. On Pro plans, the default size became small. Separately, the guideline for the medium size was lowered from 15 agents to 10 agents. The new small default was tied to Pro plans specifically.